**Once a ticket is escalated, how often am I supposed to chase the other team and update the customer, according to the customer-escalation skill?**

It depends on severity. The customer-escalation skill in Anthropic's customer-support plugin sets two intervals for each of its three levels, one for internal follow-up and one for customer updates. For Critical issues, internal follow-up happens every 2 hours, and the customer hears from support every 2-4 hours, or per the SLA (service level agreement). For High issues, internal follow-up is every 4 hours and customer updates come every 4-8 hours. For Medium issues, internal follow-up is daily and the customer is updated every 1-2 business days.